Integrations is a way to connect apps and tools to Claude, announced by Anthropic on May 1, 2025. The same announcement carried two other updates for the Claude apps. Claude's Research capability gained an advanced mode that searches the web, Google Workspace and the user's Integrations, and web search was made available globally for all Claude users on paid plans.